A music tutor takes PayPal payments for single lessons and for larger term packages. He wants his cash forecast to reflect how long his own payments really take to clear.

Anthropic's Small Business plugin handles this in its cash-flow-snapshot skill. The skill tells Claude to compute settlement lag, the gap between a transaction and its completion, from actual date pairs in the PayPal transaction history:

```
transaction_date → completed_date
```

Claude is then to use the computed mean and standard deviation per customer or transaction type.

The skill's `gotchas.md` file explains why measured values matter. It says PayPal holds funds differently for disputes, new sellers and high-value transactions, so assuming that every receipt settles in 1–2 business days makes inflow timing overconfident.